The `svac_...` service account that Anthropic creates for Claude Managed Agents (beta) exists in each workspace where sessions run. It doesn't appear among the service accounts you create, and the Admin API's service account endpoints leave it out. The Claude Console's **Usage** page does show it: the **Account** filter lists it by ID, and with **Group by** set to **API key**, its usage carries the label **Managed Agents**.